Claude needs two things to work on an uploaded PDF: a pointer to the file and a statement of what to do with it. In a Messages API request from the Anthropic Ruby SDK, both travel in the same user turn. The pointer is a block of type `"document"` with a `"file"` source, the instruction is a block of type `"text"`, and the two sit together in `content`. Uploading through the Claude Files API requires SDK 1.64.0 or newer, without a beta header.

```ruby
require "pathname"

file = client.files.upload(
  file: Anthropic::FilePart.new(Pathname("proposal.pdf"), content_type: "application/pdf")
)

content = [
  { type: "document", source: { type: "file", file_id: file.id } },
  { type: "text", text: "Summarize this document." }
]

client.messages.create(
  model: :"claude-opus-5-6",
  max_tokens: 16000,
  messages: [{ role: "user", content: content }]
)
```